While migrating to a new database, the maintainer of a wedding-photography caption tool finds two odd strings on each studio's row, one starting `uprof_` and one starting `ocon_`. He suspects one is redundant and considers dropping it.

Both should be migrated. In Claude Platform OAuth linked billing (beta), they were stored when the studio linked, and they name different things.

The `uprof_…` value is the user profile ID. The profile lives in the app owner's organization, which created it to link the customer. It goes in the path of `GET /v1/user_profiles/{id}` when checking link status.

The `ocon_…` value is the `connection_id`. A connection is the record, created by linking, that ties the customer's Claude organization to the profile. Sent in a revocation request to `auth.claude.com`, it ends that one connection.